Priya has just joined a team that puts customer support chat and video on a retail website, and she wants one list of what the browser side of Zoom Contact Center lets her call and listen for. The Zoom plugin, a Claude plugin for planning, building and debugging Zoom integrations, has such a list. It lives in Anthropic's knowledge-work-plugins GitHub repository under `partner-built/zoom-plugin`, inside a contact-center skill, in a file called the Web Reference Map. That map groups the web APIs, events and methods of Zoom Contact Center into four surfaces: the engagement APIs and events of a Contact Center App, the Campaign SDK, the video client, and Smart Embed. It also links Zoom's primary docs, including https://developers.zoom.us/docs/contact-center/web/sdk-reference/, where Priya can follow up on any name she finds.